**What a listener can read from a message**

When a listener (event-driven TypeScript script) in the email-agent demo from Anthropic's claude-agent-sdk-demos repository inspects a message, it can read the identifier, sender, recipient, subject, body and date as the strings `messageId`, `from`, `to`, `subject`, `body` and `date`. Two booleans, `isRead` and `hasAttachments`, report the read state and the presence of attachments. Labels may be missing, since that field is declared as `labels?: string[]`. The object carrying these fields into the handler function is of type `Email`.